**Q: Doesn't Claude Code in WSL pick up Windows managed settings automatically? And if it does, is my `/etc/claude-code` policy still read?**

It isn't automatic. The Boolean managed setting `wslInheritsWindowsSettings` defaults to `false`, and in that state Claude Code on WSL reads only `/etc/claude-code`.

After an admin-controlled Windows source sets it to `true`, Claude Code on WSL reads managed settings from the Windows policy chain. Your Linux-side policy becomes a fallback: `/etc/claude-code/managed-settings.json` and the files in `/etc/claude-code/managed-settings.d/` are read only when no Windows admin document is present. If such a document exists, those files are not read.

The key concerns WSL alone. It has no effect when Claude Code runs on native Windows.